Two suppliers can end up with identical scores when the StockPilot inventory agent ranks candidates for a product. Three fields then settle the matter in a fixed sequence: `unit_price`, where lower prevails; `lead_time_days`, again favoring the lower value; and finally `supplier_id`, taken alphabetically. That sequence is the tie-break rule written into `supplier-selection`, a skill in Anthropic's anthropics/cwc-workshops repository on GitHub.